**`APIKeys.Get` and `APIKeys.Update` (Anthropic Go SDK, beta)**

`client.Beta.Organization.APIKeys.Get` takes a context and an `apiKeyID` string and sends GET /v1/organizations/api_keys/{api_key_id}. Its sibling `client.Beta.Organization.APIKeys.Update` takes the same two arguments plus an `anthropic.BetaOrganizationAPIKeyUpdateParams` body and sends POST to that same path. Both are beta methods of the Anthropic Go SDK, and each one returns `(*anthropic.BetaAPIKey, error)`.

```go
// GET /v1/organizations/api_keys/{api_key_id}
client.Beta.Organization.APIKeys.Get(ctx context.Context, apiKeyID string) (*anthropic.BetaAPIKey, error)

// POST /v1/organizations/api_keys/{api_key_id}
client.Beta.Organization.APIKeys.Update(ctx context.Context, apiKeyID string, body anthropic.BetaOrganizationAPIKeyUpdateParams) (*anthropic.BetaAPIKey, error)
```